Identifying the user, and nothing more, is the purpose that Claude Code 2.1.234 assigned to one piece of account data in its instructions to Claude. Released on August 17, 2026, that version began telling Claude not to pass this data to unrelated services unless the user requested it. The data covered by the instruction was the user's account email.